`read_console`, `read_network`, `file_upload` and `javascript_exec` start out disabled in the Claude API's browser toolset. They are member tools, individual actions Claude can call in a browser your application runs. The `configs` map on the tool entry enables one:

```json
{"type": "browser_toolset_20260801", "configs": {"read_console": {"enabled": true}}}
```

Do this only when your executor (the code that carries out the calls) implements the member and the task needs it. `javascript_exec` runs with the page's full privileges, so use it only in sessions that hold no credentials.